**Handing a real file back instead of pasted rows**

Users of Ken's online shop tool ask Claude for quarterly orders, and his connector pastes thousands of rows as text. He wants them to get a CSV.

A download fits this need. It's part of the experimental MCP File Uploads and Downloads extension, so breaking changes are expected. It works for connectors added from the Connectors Directory whose server serves MCP revision 2026-07-28. The tool's result says where the file is, and Anthropic's servers get it from there. Ken adds one target per file to the `downloads` array under `_meta`:

```json
{
  "result": {
    "resultType": "complete",
    "content": [{ "type": "text", "text": "Offering q3-orders.csv for download." }],
    "_meta": {
      "io.modelcontextprotocol/files": {
        "downloads": [
          {
            "name": "q3-orders.csv",
            "mimeType": "text/csv",
            "size": 20971520,
            "url": "https://download.example.com/d/01JD3V9P4Q?sig=...",
            "credentials": "omit"
          }
        ]
      }
    }
  }
}
```

He describes the file in `content`. If the result has `structuredContent`, he describes it in that field too.